Five phrases are listed as triggers for the Zoom plugin's Unity skill: "video sdk unity", "zoom unity sdk", "unity custom video", "unity video session" and "unity video wrapper". They appear under the `triggers` key of the skill's frontmatter, alongside the setting `user-invocable: false`. The skill carrying these entries is `zoom-video-sdk-unity`, found in the anthropics/knowledge-work-plugins repository.